**Briefing: fixed options and detected options**

Two example slash commands in the interactive-commands reference of the plugin-dev command-development skill (anthropics/claude-plugins-official) differ in how they decide what to ask. Both use AskUserQuestion, the tool through which a Claude Code command asks the user multiple-choice questions.

Dependency Selection (Pattern 5) always poses the same question. Its frontmatter reads `allowed-tools: AskUserQuestion`, and it asks "Which libraries does your project need?" with `multiSelect: true`, so any combination is allowed. Every library the user selects is added to the package.json dependencies and gets sample configuration, usage examples and a documentation update.

Dynamic Options Based on Context inspects the project before asking anything. It declares `allowed-tools: AskUserQuestion, Bash, Read` and runs scripts inline with the slash command's bash execution syntax, an exclamation mark followed by a command in backticks:

```markdown
- Current language: !`detect-language.sh`
```

The detected language selects the question. For TypeScript, the command asks which features to enable: Strict Mode for maximum type safety, Decorators for experimental decorator support, or Path Mapping for module path aliases. For Python, it asks which tools to configure: Type Hints (mypy for type checking), Black for code formatting, or Pylint for linting and style.

The reference recommends 2-4 options for each question and 1-4 questions in each AskUserQuestion call. Each context-aware question offers three options, which is within that range. The Dependency Selection example lists five libraries (React, Express, TypeORM, Jest and Axios), one more than the recommended maximum.